An online fashion shop has an agent on Claude Fable 5 that rewrites thousands of product descriptions in the background. Merchandisers want to read sample descriptions before the batch finishes, so the developer needs a tool definition for passing text straight to their screen.

A tool named `send_to_user` with a single required string does it:

```json
{
  "name": "send_to_user",
  "description": "Display a message directly to the user. Use this for progress updates, partial results, or content the user must see exactly as written before the task finishes.",
  "input_schema": {
    "type": "object",
    "properties": {
      "message": {
        "type": "string",
        "description": "The content to display to the user."
      }
    },
    "required": ["message"]
  }
}
```

The `message` property carries the content, which the shop's app renders before returning a simple acknowledgement as the tool result. The definition needs a companion instruction in the system prompt, because Claude Fable 5 rarely calls this tool without one.